Before a new component is proposed, the user need or gap is stated and related existing components are tabled with the reason each falls short. Only then does the design appear: its API/props, variants, states, and which color, spacing and typography tokens it uses. Accessibility and open questions, including edge cases to resolve and decisions awaiting design review, round out the proposal. This order is the template for `/design-system extend [pattern]` in the design-system skill of Anthropic's Design plugin.